Utility models exist in Germany (Gebrauchsmuster), China (shiyong xinxing) and Japan. Germany also splits validity and infringement into bifurcated proceedings and applies the Schneidmesser/Kunststoffrohrteil questions to equivalents; China brings CNIPA examination and different claim construction; Japan has JPO examination and a narrower doctrine of equivalents; Europe has unified patent court (UPC) procedure as of 2023. Such differences are why the US framework (all-elements rule, doctrine of equivalents, prosecution history estoppel, §284/§289 damages) does not carry over, according to `fto-triage`, the freedom-to-operate triage skill in Anthropic's ip-legal plugin.